After weeks of reading, a retired teacher has narrowed his choice to two exchange-traded funds. He would like to see how they are built side by side, ask further questions about the differences, and keep the result as a file.

The `fund-comparison` skill, part of the Morningstar plugin for Claude, fits that sequence. It compares exactly 2 funds or ETFs using a structural-first Morningstar analysis, so structure comes at the beginning. The comparison starts with a structural snapshot written in Markdown. From there the skill supports targeted follow-up analysis, and it can generate self-contained HTML output.

The number matters: the skill is defined for exactly 2 funds or ETFs. The teacher names his pair, reads the Markdown snapshot, asks about the specific points that interest him, and then requests the HTML version.